An IT lead at a furniture manufacturer is an Owner of the company's Enterprise organization. An onboarding class starts in November 2026, and the trainers want new hires to get Claude's help during Claude Academy lessons from day one.

The control is Claude in Academy, a setting on Team and Enterprise plans that Owners and Primary Owners can change at any time. It turns on by default on December 10, 2026 for most organizations that haven't chosen, which is too late for this class. She finds Claude in Academy, clicks the toggle, and clicks "Enable now" to turn it on sooner. An Owner who wants the opposite clicks "Keep disabled" before December 10, 2026 to keep it off.

The Compliance API records changes to this setting.